Nadia, a backend engineer, wants generated code retried automatically when its tests fail, without looping forever.

Anthropic's article "Building multi-agent systems: When and how to use them" shows an example. A `CodingAgent` gets the tools `read_file`, `write_file` and `list_directory`. A separate `VerificationAgent` gets `run_tests`, `execute_code` and `read_file`, and its prompt says to run `pytest --verbose` and mark PASSED only if all tests pass. A loop connects them:

```python
def implement_with_verification(requirements: str, max_attempts: int = 3):
    for attempt in range(max_attempts):
        result = CodingAgent().implement_feature(requirements)
        verification = VerificationAgent().verify_implementation(
            requirements,
            result['files_changed']
        )

        if verification['passed']:
            return result

        requirements += f"\n\nPrevious attempt failed: {verification['issues']}"

    raise Exception(f"Failed verification after {max_attempts} attempts")
```

After each failure, the verifier's issues are appended to the requirements, so the next attempt sees what went wrong. With `max_attempts` defaulting to 3, Nadia gets an exception once attempts run out.